*New here. My Claude Managed Agents session runs for a while and the console stays blank. Which events should my Go code watch so that users can see something is happening?*

Two event types give you a progress display. `anthropic.BetaManagedAgentsAgentMessageEvent` holds what the agent says, as blocks in `event.Content`; print `block.Text` for each. `anthropic.BetaManagedAgentsAgentToolUseEvent` marks a tool call, with the tool's name in `event.Name`. Reach the concrete types by switching on `AsAny()`, where `stream` came from `client.Beta.Sessions.Events.StreamEvents`:

```go
current := stream.Current()
switch event := current.AsAny().(type) {
case anthropic.BetaManagedAgentsAgentMessageEvent:
    for _, block := range event.Content {
        fmt.Print(block.Text)
    }
case anthropic.BetaManagedAgentsAgentToolUseEvent:
    fmt.Printf("\n-> running %s\n", event.Name)
}
```

This goes inside the `for stream.Next()` loop, next to the cases that end it.